**Q: Does it depend on the model whether Claude still has its reasoning from step one when it reaches step three of a tool loop?**

Not within the same turn. On the Claude API, a tool loop is one assistant turn no matter how many requests it needs, and thinking produced in the turn's earlier requests remains in the context on every model.

Your code has a part to play. Each time you return a tool result, include the complete assistant message with all of its `thinking` and `redacted_thinking` blocks in their original order. Removing all of them costs Claude that reasoning, even if no error appears, while editing, reordering or removing only some blocks of a run produces a 400 error. The retained thinking is billed as input.